**Q: I just clicked "Export data" in Claude and nothing downloaded. Did it fail?**

Probably not, because the click doesn't start a download. It asks Claude to generate the export, and there may be a small delay while that happens. After processing, you receive an email with a download link, sent to the address associated with your Claude account, so check that inbox. One more condition applies when you use the link: you have to be signed in to that same account, or you won't be able to download your data.